Devon, a backend developer at a bike-share company, tried handing his analysis agent the link to a spreadsheet posted in Slack. He needs the file itself inside the agent's working session.

The Claude Cookbook's Python Slack data analyst bot for Claude Managed Agents (April 8, 2026) copies it in two hops. It downloads the attachment from Slack's `url_private` address, sending the bot token as a bearer header, and then re-uploads the bytes to the Anthropic Files API so the session can mount them:

```python
resp = requests.get(
    slack_file["url_private"],
    headers={"Authorization": f"Bearer {app.client.token}"},
    timeout=30,
)
resp.raise_for_status()
mime = slack_file.get("mimetype", "text/csv")
uploaded = client.beta.files.upload(
    file=(slack_file["name"], io.BytesIO(resp.content), mime)
)
```

Here `app` is the Bolt for Python app and `client` is `Anthropic()`. The `file` argument is a tuple of name, content and MIME type, and the type defaults to `text/csv` when Slack supplies none.